# Annotated definition: one strict tool, from schema to stream

The Python request below gives `claude-opus-5-6` a single tool with strict tool use turned on, so that its parameters match the schema exactly.

```python
client = Anthropic()
response = client.messages.create(
    model="claude-opus-5-6",
    max_tokens=1024,
    messages=[
        {
            "role": "user",
            "content": "Search for flights to Tokyo departing June 1, 2026",
        }
    ],
    tools=[
        {
            "name": "search_flights",
            "strict": True,
            "input_schema": {
                "type": "object",
                "properties": {
                    "destination": {"type": "string"},
                    "departure_date": {"type": "string", "format": "date"},
                    "passengers": {
                        "type": "integer",
                        "enum": [1, 2, 3, 4, 5, 6, 7, 8, 9, 10],
                    },
                },
                "required": ["destination", "departure_date"],
                "additionalProperties": False,
            },
        }
    ],
)
```

**Notes on the definition**

- `"strict": True` sits at the top level of the tool, beside `name` and `input_schema`.
- `departure_date` is a string with the `date` format.
- `passengers` is an integer limited by `enum` to the values 1 through 10. It isn't in `required`, so a call can omit it.
- `"additionalProperties": False` rules out keys beyond the three listed.

When the stop reason is `tool_use`, the `input` of the `tool_use` block follows this schema.

**Notes on streaming the same tool**

If you stream this request, the `tool_use` block for `search_flights` opens at the moment its first input is ready. What follows can take two shapes. The parameters might come individually, such as `destination` and later `departure_date`, or the complete input might land in one piece as the call ends. Requests that use a JSON output format get the whole call at the end, as do requests governed by Inference hooks. Those are examples rather than a full list, so write the client to accept either delivery.